A Claude Code plugin author may need to look up what a particular `plugin.json` field means, see how paths get resolved, check validation guidelines, or compare a minimal manifest with a complete one. The plugin-dev toolkit's plugin-structure skill gathers this material, with descriptions and examples for every field, into a single reference document named manifest-reference.md.